Dana runs IT for an engineering consultancy. Several engineers have wired up their own scripts that fire before Claude uses a tool, and one broken script keeps producing support tickets. She wants only company-issued automation to run.

Those scripts are hooks, which run at set points in a session. In Claude Desktop on 3P, an administrator stops users' own hooks by setting `allowManagedHooksOnly` to `true` in the Claude Code managed settings on each device:

```json
{
  "parentSettingsBehavior": "merge",
  "allowManagedHooksOnly": true
}
```

The `"merge"` line matters when these are the device's first managed settings, which could otherwise replace Claude Desktop's policy, including the sandbox. Because Claude Code on an SSH host doesn't read the device's managed settings, Dana also deploys the same managed settings file on each remote host. The key stops hooks from plugins that Claude Desktop delivers too, while hooks under the managed `hooks` key keep running.